**Isn't Claude on Vertex still a private beta in the TypeScript SDK?**

An old internal wiki page says so, and I'm wondering how long the Vertex client has even existed.

**Answer:** That page is out of date. The Anthropic TypeScript Vertex SDK first added support for Google Vertex in version 0.1.0, released on 2024-01-23. Version 0.2.0 followed on 2024-02-13 and made messages generally available, which was flagged as a breaking change. Then version 0.3.0, released on 2024-03-19, reported that the Vertex API was no longer in private beta. Your wiki page describes the situation before that March 2024 release.